**How to gather material for a company-wide newsletter**

These steps follow the company newsletter guide (`skills/internal-comms/examples/company-newsletter.md`) in the internal-comms skill of Anthropic's anthropics/skills repository. The guide lists five places for Claude to try, provided that it has access to them: Slack, email, calendar, documents and external press.

1. **Search Slack for widely seen messages.** Look in channels that have lots of people. Within those channels, the signal is a message with lots of reactions or lots of responses in its thread.

2. **Read email for executive news.** The messages worth finding come from executives and discuss company-wide announcements.

3. **Scan the calendar for big meetings.** Check whether any meetings had large attendee lists, paying particular attention to All-Hands meetings and big company announcements. When documents were attached to those meetings, the guide calls them "great links to include".

4. **Find new documents that drew attention.** The window here is the last week or two, and a document qualifies if it was newly published and got a lot of attention. The guide has in mind things like company-wide vision docs, plans for the upcoming quarter or half, and material authored by critical executives. These can be linked in the newsletter.

5. **Note outside coverage.** References to articles or press that the company received over the past week can go in as well, and the guide remarks that this "could be really cool too".

The two time windows differ slightly: new documents reach back a week or two, while press covers the past week.